**An append step that needs a guard**

Code that finishes a multi-request Claude turn often ends with one unconditional line: add the final blocks to the `assistant` message and move on. That line is right almost every time, but one rare case calls for the opposite. There, the response is discarded, its `content` never joins the message, and no tool call from it gets executed. Applications built on Resumable Messages (in beta on the Claude API, header `resumption-2026-10-08`) meet this case under the name `schema_enforcement_failed`.